**Troubleshooting: an agent's command reached a host that you never allowed on the self-hosted Claude Managed Agents server**

**What you see.** An agent ran a shell command that downloaded a file from a public site. The site is not an MCP server or Git host that you allowed, and it matches none of the destinations that the server connects to.

**Cause.** The server did not make that connection. In self-hosted Claude Managed Agents you run the server, its database, and the sandboxes, and separate programs called workers take work from the server and execute the agent's shell and file tools in the sandboxes. The server's list of destinations applies to the server alone. A worker's reach is set by the network access that you give its container, VM, or other sandbox, and every command that passes through the worker shares that reach.

**Fix.** Tighten the network access of the sandbox in which the worker runs. Narrowing the server's allowed MCP servers or Git hosts does not restrict agent commands.

**Rule out the egress gateway.** If you run this optional component, it is another origin of outbound traffic. It connects to the hosts that you list for it and sends them the credential values that you stored for them, so check whether the host is on its list.

**Confirm the server's behavior.** Match each kind of server destination to the hosts that your deployment uses for it. Then look through your egress proxy or firewall log for server traffic to any host outside that set.